**Why did fast mode move my Sonnet thread to Opus?**

*I thought `!fast` would just give me a quicker Sonnet. Instead, Claude's reply in Slack said it was now on an Opus model. Bug?*

That's by design. Fast mode in Claude Tag (Team and Enterprise plans, once an Owner allows it) gives faster output at a higher cost per token, and it runs on Opus models. When you send `@Claude !fast` in a thread that's already on an Opus model, the thread keeps that model. A thread on something else, such as Sonnet, gets switched to the newest Opus model you can use, and Claude's reply names it. One caveat applies: replies get faster only if that Opus version supports fast mode.